Rejecting a job because of a field the customer left blank would be guessing, so a possible violation that depends on missing information does not halt the intake of an RFQ; it feeds the bid/no-bid score instead. The same route is taken by milder worries like a tolerance that is tight yet achievable, a material that is awkward, or a difficult-looking date. Only violations that follow from stated facts qualify as hard disqualifiers. The Claude for Manufacturing plugin sets this limit in its customer-inquiry-intake skill.